Haiku is not recommended for extraction by the README of the Claude for Healthcare contracts skill. In the authors' measurements it scored 72% on paraphrase recall and 88% on amendment-chain resolution in family mode, and 26% of documents needed rescue. Rejected quotes triggered retries, and its recall misses are invisible to the rescue pass. Although it is the "fast" model, its 500-document sweep was the slowest measured, at 590 seconds on the one test machine, because weak extraction costs retry rounds and rescue work.